**`stdout` and `stderr` in `Bash` tool output**

`stdout` and `stderr` in the output of Claude Code's built-in `Bash` tool don't mirror the command's two streams. `stdout` holds everything the command printed, with its standard output and standard error merged into one interleaved stream. `stderr` carries notices added by the tool itself. Python Agent SDK code reads both from `UserMessage.tool_use_result`.

```python
{
    "stdout": str,  # command's stdout and stderr, interleaved
    "stderr": str,  # notices from the tool, not the command's stderr
    # ...
}
```